**Errors are not evidence of posture drift**

An alerting job that reads an empty result as "the attestation disappeared" will raise false alarms whenever a request fails. In the Compliance API's daily Security posture check, a failed call is never a change. Pace the calls, handle 429 responses, and retry. Should the retries fail too, any pending Look into mismatch for that organization stays where it was, with its wait neither advanced nor restarted. The status for that organization is "not read on this run."